**Managed laptops that stopped receiving their settings**

An endpoint administrator set up a batch of agency laptops from an old configuration template, and none of them pick up any Claude for Government settings. Laptops configured from a newer template work fine.

The value to check is each device's `bootstrapUrl`, the address that the device gets its settings from. Claude for Government release 2026.11.10.1 removed the `/gateway-api/bootstrap` address as a breaking change. A device whose `bootstrapUrl` still ends in that path gets no settings. Devices must use the documented address, whose path includes `user`:

```text
Removed ending:     /gateway-api/bootstrap
Documented ending:  /gateway-api/user/bootstrap
```

The administrator changes `bootstrapUrl` on every affected laptop to the documented address ending in `/gateway-api/user/bootstrap`, and corrects the old template so that future laptops don't inherit the removed path.